**Got `notifications/tools/list_changed`. Now what?**

Ask for the list again. A Model Context Protocol (MCP) client typically reacts to that notification by sending a new `tools/list` request, including the standard `_meta` fields. In version 2026-07-28 it looks like this:

```json
{
  "jsonrpc": "2.0",
  "id": 5,
  "method": "tools/list",
  "params": {
    "_meta": {
      "io.modelcontextprotocol/protocolVersion": "2026-07-28",
      "io.modelcontextprotocol/clientInfo": {
        "name": "example-client",
        "version": "1.0.0"
      },
      "io.modelcontextprotocol/clientCapabilities": {
        "elicitation": {}
      }
    }
  }
}
```

This is a new request with its own `id`, not a response to the notification, which expects none. The server's answer contains the updated tools. Repeating the notify-then-list sequence forms a refresh cycle that keeps the client's understanding of the available tools current. Since notifications are best effort, poll as well.